Add new messages and leave everything earlier untouched: that habit keeps Claude's thinking blocks valid across turns on models such as Claude Mythos 5.1. Each block of earlier reasoning is tied to the `system` prompt, the `tools` and all messages that preceded it. Rewording the system prompt, changing a tool or editing message one is enough to break that tie for the blocks that follow, and a 400 error can result. The test involved is the prefix check, part of preserved thinking in the Claude API.